A podcast production tool exposes a public URL that receives notifications about its show-notes agent. Anyone who finds the URL could post to it, so the developer has started writing his own hashing and clock-comparison code, followed by a JSON parser.

The Java SDK for Claude Managed Agents already covers those steps. A webhook is an HTTP request that delivers an event to your endpoint, and `client.beta().webhooks().unwrap(...)` verifies one. It checks the signature, checks the timestamp and parses the event. If it cannot, it throws `AnthropicWebhookException`, which is the handler's signal to reject the request.

```java
var webhookEvent = client.beta().webhooks().unwrap(UnwrapWebhookParams.builder()
    .body(rawBody)
    .headers(Headers.builder().putAll(requestHeaders).build())
    .build());
```

Here `rawBody` is the request body as received and `requestHeaders` is a `Map<String, List<String>>`. The method sits in the `beta()` namespace.